**A local session with no email address**

If an account has been deleted, or a person has left every organization that the requesting key may read, the Claude Compliance API returns null for `user.email_address` on that person's local sessions. The session still identifies who was authenticated when it ran, because `user.id` is filled in on every session. Both values sit inside the `user` object, which is present on each local session without exception.